Size limits in the Claude Files API work at two levels. At the file level, a single upload may be at most 500 MB. At the organization level, all stored files together may reach at most 1 TB. The Files API is the feature that keeps uploaded files so Messages API requests can reference them by `file_id`, and both limits apply to what it stores.